**Q: I'm new to Anthropic's On-Call Kit. What in it deals with passing the shift to the next person?**

That is the job of the `handoff` skill, found at `skills/handoff/SKILL.md` in the anthropics/oncall-kit repository. In this kit a skill is a markdown instruction file that tells Claude how to do one job, and this one covers the weekly on-call handoff: everything the incoming on-call needs, triage-ready, posted to the channel at the shift boundary.

It has two kinds of trigger. One is the weekly routine firing. The other is a person asking for a handoff, a shift summary, or to "catch the next on-call up". The repository is labelled a reference implementation that is not maintained and not accepting contributions.